**Porting a library cataloguer from an SDK to plain HTTP**

A public library's cataloguing script asks Claude for author, title and subject data in a fixed shape. It was written with an SDK's `.parse()` method and passes `output_format`. A colleague is now rewriting the call as a raw HTTP request and needs to know which name belongs in the body.

The answer is `output_config.format`. It is the canonical API-level parameter for JSON outputs, the structured outputs feature that holds Claude's response to a JSON schema:

```
output_config: {format: {...}}
```

The name `output_format` is a convenience parameter that only some SDK methods accept, `.parse()` being one example. The old script may keep it in its `.parse()` call. The HTTP version, and any code that calls `messages.create()` directly, should use `output_config` with `format` nested inside.